**Q: So I got Claude Code running through our company proxy by changing the API address, and now Remote Control isn't available. Did I break something?**

Nothing is broken; that is the expected result. The `ANTHROPIC_BASE_URL` environment variable overrides the API endpoint so that Claude Code routes its requests through a proxy or gateway:

```bash
export ANTHROPIC_BASE_URL="https://proxy.example.com"
claude
```

Whenever that variable points at a host other than `api.anthropic.com`, Claude Code disables Remote Control. The feature behaves the same way on Amazon Bedrock, Google Cloud's Agent Platform, and Microsoft Foundry, where it is also disabled. As long as `ANTHROPIC_BASE_URL` names your company's proxy host, Remote Control stays off.